Under its analytics category, the search-strategies reference of the cowork-plugin-customizer skill (part of Anthropic's knowledge-work-plugins repository) suggests two searches for identifying an organization's analytics tool during plugin customization:

```
"Datadog" OR "Grafana" OR "Mixpanel"
"monitoring" OR "observability"
```

The first targets product names and the second targets general terms. The reference adds dashboard links and alert configurations as the things to look for.